Near the top of a Go script that writes trail descriptions for a hiking club sits a constant holding the author's real Claude key. He pasted it there to get a quick test running, and it stayed.

With the Claude API Go SDK, a key should not be hardcoded. For local development the preferred form is the client with no arguments, which resolves credentials from the environment through `ANTHROPIC_API_KEY`, `ANTHROPIC_AUTH_TOKEN`, or an `ant auth login` profile:

```go
client := anthropic.NewClient()
```

He can delete the constant and set `ANTHROPIC_API_KEY` in his shell. The SDK does offer an explicit form, using the package `"github.com/anthropics/anthropic-sdk-go/v2/option"`:

```go
client := anthropic.NewClient(
    option.WithAPIKey("your-api-key"),
)
```

That version is only for when a specific key must be injected, which is not the case for a script running on his own machine.